A Business Requirements Document (BRD) was, according to Jon Blackwell, Manager of Business Systems at HubSpot, the part of every project nobody looked forward to before Claude Cowork. Blackwell said writing one involved reviewing handwritten notes, comparing versions across the team, and coordinating reviews before anything could be finalized. In Anthropic's Cowork Q&A, Blackwell put the cost at days or weeks of overhead before the real work could begin.